The codes `human_review_on_with_external_storage` and `approval_required` both concern Anthropic Human Review. The Claude Admin API puts them in `error.details.error_code` when attaching your own Amazon S3 bucket to a workspace fails under Enterprise Frontier Safeguards (EFS, in beta). The first says that review is still on, so set `inference_data_privacy.human_review` to type `disabled` in the attach request itself. The second says that Anthropic hasn't approved your organization to turn review off. This Python SDK request includes the setting:

```python
client = anthropic.Anthropic()

workspace = client.beta.organization.workspaces.update(
    "wrkspc_01JwQvzr7rXLA5AGx3HKfFUJ",
    inference_data_privacy={
        "safeguards_storage": {
            "type": "external",
            "external_storage_id": "estrg_01SDCCSbTxrXDpWc1phhtcfK",
        },
        "human_review": {"type": "disabled"},
    },
    betas=["efs-2026-10-01"],
)
```